**Design note: a cleanup command on the Anthropic Go SDK's beta organization API**

This command removes three kinds of object through anthropic-sdk-go: spend limits, RBAC (role-based access control) groups, and members of those groups. Every method involved is beta and lives under `client.Beta.Organization`.

**Selecting a group.** The command first shows candidates with `RBACGroups.List(ctx, query)`, where `query` is an `anthropic.BetaOrganizationRBACGroupListParams`. That call sends GET /v1/organizations/rbac_groups and produces a `*pagination.PageCursor[anthropic.BetaRBACGroup]`. Once the operator picks one, `RBACGroups.Get(ctx, rbacGroupID)` fetches it from GET /v1/organizations/rbac_groups/{rbac_group_id} as a `*anthropic.BetaRBACGroup` for a confirmation prompt.

**One function per removal.** The three removal methods all send DELETE, but each returns its own type, so the design keeps them in separate functions.

- `SpendLimits.Delete(ctx, spendLimitID)` targets /v1/organizations/spend_limits/{spend_limit_id} and returns `*anthropic.BetaOrganizationSpendLimitDeleteResponse`.
- `RBACGroups.Delete(ctx, rbacGroupID)` targets /v1/organizations/rbac_groups/{rbac_group_id} and returns `*anthropic.BetaDeletedRBACGroup`.
- `RBACGroups.Members.Remove(ctx, userID, body)` targets /v1/organizations/rbac_groups/{rbac_group_id}/members/{user_id} and returns `*anthropic.BetaDeletedRBACGroupMember`.

**Signatures differ as well.** The two `Delete` methods accept just a context and an ID string. Member removal is named `Remove`, needs a third argument of type `anthropic.BetaOrganizationRBACGroupMemberRemoveParams`, and takes the user ID as its string, unlike `Members.List` and `Members.Add`, which take the group ID.

```go
limitRes, err := client.Beta.Organization.SpendLimits.Delete(ctx, spendLimitID)
groupRes, err := client.Beta.Organization.RBACGroups.Delete(ctx, rbacGroupID)
memberRes, err := client.Beta.Organization.RBACGroups.Members.Remove(ctx, userID, body)
```